**Does Anthropic log anywhere which part of my JWT it didn't like? Claude Platform OAuth keeps refusing to authenticate our app.**

It does for two of the three endpoints. The error you're seeing is `invalid_client`. From the pushed authorization request (PAR) or token endpoint, it means the client ID is unknown or the client assertion failed a check. The client assertion is the short-lived JWT that your identity provider signs. Open your app's **Client authentication history** in the Claude Console, which says which check failed.

The revocation endpoint, `https://auth.claude.com/v1/oauth/revoke`, isn't recorded in that history. For an `invalid_client` there, compare your assertion against the required claims yourself. For example, its `aud` is your app's configured audience, not your client ID. Claude Platform OAuth is in beta and can change.